**Give me the checklist: SDK-side retries after a Claude refusal, Ruby, provider has no server-side fallback.**

There are two pieces, one at client creation and one on every call.

First, build the client with the beta middleware. Its constructor takes an array of model hashes, holding that provider's model ID:

```ruby
# keyword argument when creating the client
middleware: [Anthropic::BetaRefusalFallbackMiddleware.new([{model: provider_model_id}])]
```

Second, pass a fallback state object in `request_options` on each `client.beta.messages` call:

```ruby
state = Anthropic::BetaFallbackState.new  # one per conversation

client.beta.messages.create(
  model: main_model_id,
  max_tokens: 16000,
  messages: messages,
  request_options: {fallback_state: state}
)
```

Leave the `fallbacks` parameter out of these requests. This setup is meant for providers without server-side fallback support; where that support exists, new Claude Fable 5.2 code sends `fallbacks` on the beta messages call instead.